**Q: I've built multi-agent setups before and I'm reading the chief of staff example in claude-cookbooks. Am I right that the recruiter's contribution to a strategic brief covers retention and the outside talent market, not just hiring?**

That's right. In the `strategic-brief` slash command of the Claude Agent SDK chief of staff agent, in Anthropic's claude-cookbooks repository, the Talent Perspective part comes via the `recruiter` subagent and has four items:

```markdown
## Talent Perspective (via recruiter)
- Team capabilities required
- Hiring implications
- Retention considerations
- Competitive talent landscape
```

Hiring implications are one of the four. Alongside them, the command asks for the capabilities the team would need, considerations about retaining people, and the competitive talent landscape.